Claude Managed Agents, as used in the Claude Cookbook's MongoDB Atlas fraud-review design, runs two things on Anthropic's side: the agent loop and the sandbox. The data path to MongoDB belongs to the developer's own application, where the Python driver `pymongo` serves as the host-side connection. The agent reasons over what MongoDB retrieves and writes its verdict back, and at no point does the database credential enter the agent context or the agent's sandbox.